The setup token of a Claude Enterprise MCP tunnel lets whoever holds it add a certificate authority (CA) to the tunnel or revoke one. Any setup token is readable by a network forward proxy that intercepts TLS. When that proxy inspects all connections, the connect token and your tunnel hostnames are readable to it as well. Someone holding the two tokens together can impersonate the stack's proxy, `mcp-proxy`, so revoke the setup token once setup is finished.